**Our eval set for a Claude API product has grown well past a few hundred cases. Can a model review each one, and what would that cost?**

Yes. For sets beyond a few hundred items, use a per-case LLM auditor, which is Tier 3 of a case-set audit, after scripted checks on the full set and a close read of a sample. Run one isolated model call per case with a tight audit prompt, collect a structured verdict from each call, and aggregate the verdicts. The cost is roughly N cheap-model calls for N cases, so it grows with the size of the set. If you are auditing on someone else's behalf, give them an estimate and ask before running it.